**We switched our annual Team subscription to the Claude Team plan for scientists partway through the year, and everyone's on the free seats. With nothing to pay, does our leftover prepaid money just get wiped?**

It doesn't. The unused portion of your prepaid annual Claude Team term became a credit on your workspace's billing account, and it remains there until a charge is generated. Because Standard seats cost $0 per user per month, your monthly invoices are $0 and there's nothing for the credit to cover yet. Adding Premium seats, at $15 per user per month, is one example of what creates a charge, and the credit is then applied to those invoices automatically. It's an account credit, not a refund to your original payment method.